**Pre-launch cost checklist for a Claude Platform agent**

Work through the list in order. The early items are free wins, which reduce spend and leave output quality alone. The later items are tradeoffs, which exchange cost for intelligence.

**Free wins**

1. Prompt caching is on. It goes first because every turn of an agentic task resends the whole growing conversation by default, including system prompt, tool definitions and prior turns. Task cost therefore rises with roughly the square of the number of turns.
2. Unneeded tokens are trimmed (token hygiene).
3. The prompt has been audited against the model that will actually run it.
4. Jobs that can wait up to 24 hours go through batch processing, which costs 50% less at the same output quality. Latency is the price of that discount, so work that needs a prompt answer stays out of batches.

**Tradeoffs**

5. Model, effort level and any multimodel architecture have been chosen deliberately, along with whether to show the model an elapsed-time clock.
6. The output cap fits the work. If attempts end with `stop_reason: max_tokens`, raise `max_tokens` to 64,000. In Anthropic's internal, directional tests, only 7 of about 18,000 turns ran longer, and cost per solved task did not go up.
7. If a few runs of the loop are very costly, a Claude Managed Agents session budget is set. Its amount is in cents, so "500" means $5.

**Backstop**

8. A workspace spend limit is in place. It backs both groups of levers, and for loops with rare expensive runs it pairs with the session budget.